**How can I see what's inside a plugin without downloading it? And why do half the entries lack a description?**

Read `components` on the Claude Enterprise Plugins API plugin object. It lists the parts of the served version, the one members receive, each with `type`, `name`, and `description`. Entries are ordered by type in the sequence `skill`, `mcp_server`, `command`, `agent`, `hook`, `cli`, and by name within a type.

For three types, `name` has a specific meaning. An MCP server is named by its key in the manifest, a hook by the event it runs on, and a CLI by its executable's name. Those same three types always have a `null` `description`, which probably accounts for your gaps. The `components` field itself is `null` when components were not recorded.